**I'm writing my first Claude Code plugin and want per-project settings. I assumed they'd go in a JSON file in the plugin's own folder. Is that the pattern plugin-dev shows?**

No. The examples in plugin-dev's plugin-settings skill use a markdown file at `.claude/<plugin-name>.local.md`, such as `.claude/my-plugin.local.md`. It has two parts. At the top is YAML frontmatter, a block of key-value settings enclosed between two `---` lines. After it comes an ordinary markdown body with notes or instructions for people to read:

```markdown
---
enabled: true
mode: standard
---

# My Plugin Configuration

Plugin is active in standard mode.
```

Here `enabled` and `mode` are the settings, and the heading and sentence underneath form the body.